At a chain of yoga studios, a Go developer is building a class-booking assistant on Claude. She has two small functions around every call. One should see the outgoing request before anything else touches it and see the response last, after every other change. She is unsure how to guarantee that position.

Anthropic SDK middleware gives it to her. A middleware is a function that runs around each HTTP request, with "before" code ahead of the call to the next handler and "after" code behind it. Middleware runs in registration order, and each one wraps the next. The one registered first therefore starts first on the way out and finishes last on the way back.

In Go she passes `option.WithMiddleware(first, second)` when creating the client, with her outermost function as `first`. Inside each function, `next(req)` marks the boundary between the two halves.